**Should Claude strip out legal terms in a summary, or keep them?**

That depends on who will read it. Readability, one of the success criteria for Claude's legal summaries, has a baseline that applies to everyone: the text should be clear and easy to understand. An extra condition applies when the audience is not made up of legal experts. For those readers, the summary should not include legal jargon that could confuse them.

So a sublease summary written for a tenant with no legal background should leave out confusing jargon, while one written for attorneys is not under that restriction. Whatever terminology does appear must still be correct and aligned with legal standards, which the legal precision criterion covers.